When did anyone last confirm that a scheduled workflow in Claude Cowork is still turning out good work? Did a connector retrieve the material that was needed, or only what was easiest to locate? What could make a given output wrong, asked before putting it to use? These questions keep evaluation part of using Claude Cowork. Anthropic's curriculum ties them to the Lasting, Middle and Basic levels respectively and refers to them as Discernment checks.